**Q: I want a "Sources" list under Claude's streamed answers, with a link and maybe how old each page is. Is that data in the stream?**

Links and titles are there. With the web search tool enabled on a Messages API stream, the `web_search_tool_result` block contains `web_search_result` entries. One from Anthropic's Claude Opus 5.6 example, with the long string shortened:

```json
{"type":"web_search_result","title":"Weather in New York City in May 2025 (New York) - detailed Weather Forecast for a month","url":"https://world-weather.info/forecast/usa/new_york/may-2025/","encrypted_content":"Ev0DCioIAxgCIiQ3NmU4ZmI4OC1k...","page_age":null}
```

Use `title` as the link text and `url` as the target. The entry also has an `encrypted_content` string and a `page_age` value. In this example `page_age` is `null`, so your list should render properly when no age is given.